**Q: I'm writing client-side validation for Claude Tag settings. What shape does the reply mode need before I send it?**

Require an object whose `type` is one of `automatic`, `mention_only`, `always_awake` or `thread`:

```json
{"settings": {"reply_mode": {"type": "always_awake"}}}
```

The Claude Tag API (beta, Claude Enterprise organizations only) returns `400` for three malformed inputs, whether the target is a channel or a workspace:

* A bare string, such as `"always_awake"`
* An object with no `type`, such as `{}`
* An object with a `type` that the API doesn't know

A correct shape is necessary but not sufficient. Workspaces and some channels can't store a reply mode, and `always_awake` or `thread` can be unavailable in a channel.